Updating an agent in Claude Managed Agents creates a new version of it. The request goes to `/v1/agents/$AGENT_ID`, or through the CLI:

```bash
ant beta:agents update --agent-id "$AGENT_ID" --version "$AGENT_VERSION" --system "..."
```

Any array that is sent replaces the old array in full, while fields left out keep their values. The `version` field is optional. Passing the current version makes it a concurrency guard, and a mismatch returns 409. Leaving it out gives last-write-wins behavior.